**Sonnet 5.6 rejects "disabled" even at a lower effort**

*Claude Sonnet 5.6 returns 400 for `"thinking": {"type": "disabled"}`. I lowered the effort, which is the rule I remember from Claude Opus 5, and the error stayed. Why?*

That rule belongs to Claude Opus 5 and does not carry over. On Claude Sonnet 5.6, Claude Opus 5.6 and Claude Opus 5.5, thinking is always on, and `{"type": "disabled"}` returns a 400 at every effort level. Sending a thinking budget (`budget_tokens`) also returns a 400 on these three models.

Two Messages API forms are valid, and they are equivalent: omit `thinking` altogether, or send it explicitly as adaptive.

```json
"thinking": {"type": "adaptive"}
```

To change how deeply these models think, set `output_config.effort`.